**Q: We set `disableAutoUpdates` and push Claude Desktop versions ourselves. Why do users see an offer to relaunch after we install a new build?**

That offer is intended. Claude Desktop v3.6556.1 (2026-10-22) changed the behavior under the managed `disableAutoUpdates` key: when a newer version is installed while Claude is open, the app offers to relaunch into it. In your case, the newer version is the build that you installed while the user still had the older one running.

The release named the platforms where the offer appears: macOS, Linux, and the MSIX package on Windows. For Windows devices, MSIX is the only package that it listed.